`tsp:write`, a classic Zoom OAuth scope, is associated with four APIs: "Add a user's TSP account", "Update a TSP account", "Delete a user's TSP account" and "Set global dial-in URL for a TSP user". `tsp:write:admin` has the same four plus "Update an account's TSP information". `tsp:master`, described as "View and manage sub account's TSP account info", lists eight APIs, which are every TSP read and write API. The Zoom plugin in Anthropic's knowledge-work-plugins repository records these scopes in `classic-scopes.md`.